Sketching an architecture for a food-truck scheduling service, a developer draws two boxes of custom plumbing: one to give an agent the week's pitch permits and sales history, another to bring back the route plan it produces.

Claude Managed Agents (beta) covers both directions through the Files API, forming a bidirectional file bridge.

From host to agent, the developer uploads reference data and attaches it in the session's `resources` as `{ type: "file", file_id: file.id }`. It is mounted read-only under `/mnt/session/uploads/`.

From agent to host, the agent uses `write` or `bash` to save artifacts in `/mnt/session/outputs/`, where they are captured automatically. The service lists them with `scope_id` set to the session ID plus the `managed-agents-2026-04-01` beta header, then downloads them.

A self-hosted sandbox differs: it has no outputs directory, resource mounting behaves differently there, and the developer collects deliverables personally.